**How do I ship a bug fix for a plugin that's already in the Claude directory?**

*I'm new to this. I fixed a broken skill in my plugin's repository and assumed I'd need to upload a new package somewhere, but I'm not sure where.*

There's no upload step for this. The Claude directory tracks a particular branch or tag for your plugin, so you release by pushing your fix to that branch or tag. The directory picks up the new commit and runs it through the same validation and security scan that your first submission went through. The outcome appears as a new version on the plugin's page in the developer portal at claude.ai/directory/manage, which is where you can check how the release fared.